**The Jobber plugin's tools, compared by record type**

The Jobber plugin for Claude lists 20 tools in its Claude marketplace entry: three create tools, seven get tools, seven search tools, and three update tools. Every name joins a verb to a type of Jobber record, and seven record types appear. Arranging the names by record type shows which verbs go with each one.

| Record type | Create | Get | Search | Update |
|---|---|---|---|---|
| Client | create_client | get_client | search_clients | update_client |
| Property | create_property | get_property | search_properties | update_property |
| Request | create_request | get_request | search_requests | update_request |
| Invoice | none listed | get_invoice | search_invoices | none listed |
| Job | none listed | get_job | search_jobs | none listed |
| Quote | none listed | get_quote | search_quotes | none listed |
| Visit | none listed | get_visit | search_visits | none listed |

Clients, properties, and requests are the three record types with a tool under all four verbs, which accounts for 12 of the 20 tools. Invoices, jobs, quotes, and visits each have only a get tool and a search tool listed, which accounts for the other eight.

The names also follow a pattern in grammatical number. Create, get, and update tools use the singular noun, as in create_property, get_property, and update_property. Search tools use the plural, so the matching name is search_properties.